**Thinking of trying CMEK on a Claude workspace for a week and switching back to the default if we don't like it. Any catch?**

There's a big one: attaching a customer-managed key is permanent, so it doesn't suit a one-week trial. It also turns off some features, and you should check which ones before you attach it.

A customer-managed key (CMEK) is an encryption key in your own key management service that encrypts your data. The default that you have today is an Anthropic-managed key, which Anthropic uses to encrypt your data when you don't attach your own. On a workspace that already serves traffic, a customer-managed key takes up to a day to take effect. Both terms come up with Enterprise Frontier Safeguards (EFS, in beta).